Halfway through a game session, Elena's narrative app needs to give Claude new standing instructions. Her workaround disguises them as a player message, which clutters the transcript. She also wants more than a single number for the tokens in each reply. The app uses the Anthropic TypeScript SDK.

Version 0.100.0, released on 2026-05-28, covered both needs. It added support for mid-conversation system blocks, meaning system content placed partway through a conversation, and for `usage.output_tokens_details`, the usage field with details on output tokens.

There is a related but separate addition for streaming code. Version 0.106.0, released on 2026-06-24, added client support for `system.message` streaming events. Elena needs 0.100.0 for the system blocks and the usage field, and 0.106.0 or later to handle `system.message` events.